# Worked example: two single-select fields under MCP proposal SEP-1330

A developer writing a Model Context Protocol (MCP) server in TypeScript wants the user to answer two questions through elicitation, each by picking one value from a list. The types below come from SEP-1330, created on 2025-08-11, which preserves the accepted design. The current MCP specification remains the authority on requirements.

Both fields can share one type annotation, because `SingleSelectEnumSchema` is defined as `UntitledSingleSelectEnumSchema | TitledSingleSelectEnumSchema`. Either variety has `type: "string"`, and in either one `title` and `description` are optional.

The first question asks for a meal. Its values are ordinary words, so `UntitledSingleSelectEnumSchema` is the simpler fit. It needs only the JSON Schema keyword `enum` with an array of strings:

```typescript
const meal: SingleSelectEnumSchema = {
  type: "string",
  title: "Meal",
  enum: ["Breakfast", "Lunch", "Dinner"],
};
```

The second question asks for a room, and the values are internal codes that need labels. To add titles in the standards-compliant way, the developer drops the `enum` array and writes a `oneOf` array in its place. Every object in it has a `const`, the value, and a `title`, the name displayed for it:

```typescript
const room: SingleSelectEnumSchema = {
  type: "string",
  title: "Room",
  description: "Where the meal is served",
  oneOf: [
    { const: "r-101", title: "Garden room" },
    { const: "r-204", title: "Library" },
  ],
};
```

The outer `title` names the whole field, while each inner `title` names one choice. The `meal` schema leaves out `description`, which is valid because that field is optional.